**Troubleshooting `/claude-api build-eval`**

These entries cover the `claude-api` skill's command for building an eval, a measurement of whether a Claude-powered app works.

**The session produced an essay about evaluation and nothing to run.**
That misses the goal. `/claude-api build-eval` is supposed to ask its interview questions and work through approvals with you, ending in a runnable eval you trust. Check for three things: input examples, a means of running the app on each one, and a means of grading each output.

**The work stopped after the inputs were proposed.**
The pause is intended. The inputs and the grading method each need your explicit yes before building continues, so reply in words. You may be asked to confirm a restated final version if the proposal went through several refinements.

**The chat shows a headline but no per-case detail.**
Open `report.html` at the path given. Individual cases, prompts and per-case scores are reviewed there. The chat mentions one or two specific cases only when there is a reason to look at them first.

**I was never asked what "good" means.**
Raise it, because it is one of the key decisions. The others include the grader type, the origin of the inputs and the guardrails that matter.

**The eval runs, but I am unsure it is finished.**
Apply the command's quality bar: could this eval be used to make a deploy decision? Look at the inputs and ask whether they are the cases you care about, then look at the grades and ask whether they measure the right thing.